MGT Quoting, the Claude marketplace plugin that lets licensed insurance agents quote MGT small-business commercial insurance without leaving Claude, has an account requirement. The agent needs an MGT agency account, and that account must have quoting access. To connect, the agent signs in with existing MGT credentials.